**The layout of the Claude Code extension for VS Code**

The Claude Code extension puts Claude inside the VS Code window. After you install it and sign in, you can hold a conversation with Claude, add files to that conversation, switch between models, review the edits Claude makes and undo them, and manage your sessions. You can also connect outside tools: MCP servers, plugins, and Chrome.

Two areas carry most of this work. The first is the chat panel, where you read your conversation with Claude. It appears either in an editor tab or in a sidebar. The second is the sessions list, which shows both past and running conversations for the folder that is currently open. Clicking the Claude icon in the Activity Bar brings up that list. A separate button, **Session history**, is for finding a past conversation.

The Claude icon appears in more than one place, and the location determines what it opens. The Activity Bar icon leads to the sessions list, while the icon at the top right of the editor leads to the chat panel. The editor icon works while you have a file open. The Status Bar has an entry labeled **Claude Code** that opens the same chat panel whether or not any file is open.

The look of the chat panel can vary between installations. As of v2.1.339, first-time installs in desktop VS Code get a particular default design. A user whose chat panel looks different from that default can turn on the **New Look** setting to get it.